**How to get the Claude in Chrome extension installed, signed in and connected**

Claude in Chrome works in the Chrome side panel, in Claude Cowork, and in Claude Code, and it is available on the Pro, Max, Ultra, Team, and Enterprise plans, all of which are paid. Setup can stall at installation or sign-in, or later when the extension has to connect to Claude Desktop or Claude Code.

**When the extension won't install or sign in**

1. Verify that your subscription is an active paid one: Pro, Max, Ultra, Team, or Enterprise.
2. On a Team or Enterprise plan, ask your admin to confirm that the extension is enabled for your organization.
3. Clear the browser cache and the cookies for claude.ai.
4. Sign out of your Claude account and sign back in.

**When the extension won't connect to Claude Desktop or Claude Code**

1. Begin with the Chrome extension itself. Restart it or update it. This first step is the same whether the failed connection is to Claude Desktop or to Claude Code.
2. For Claude Desktop, look at the Claude in Chrome toggle in the app's Connector settings. If that toggle isn't active, restart or update Claude Desktop.
3. For Claude Code, restart or update Claude Code if the extension won't connect to it.

The two lists use different tools. Installation and sign-in trouble calls for checking the plan, the organization's settings, stored browser data and the account session. Connection trouble calls for restarting or updating software, starting with the extension.